**Smooth UX: a Claude plugin for responsive front ends**

Smooth UX is a plugin in the Claude marketplace, made by Thinh Le. Its purpose is to make a web app feel responsive, and it is intended for front ends built with React and Next.js.

The listing names five techniques. The first is that every click answers, and the listing spells out the answer as three states: pressed, busy and done. A control that follows this pattern shows that it was pressed, shows that work is under way, and then shows that the work has finished. The second technique is optimistic UI with revert. An optimistic interface displays the expected result of an action before it is confirmed, and the revert undoes that display when the action fails. The third is content-shaped skeletons, which are placeholders drawn in the shape of the content that has not yet arrived. The last two are instant route feedback, which concerns moving between the routes of an app, and cheap motion.

The plugin contains one skill, named smooth-ux. Its description begins, "Make a web app feel responsive and alive." It repeats the pressed, busy and done states and then attaches a condition to two of the techniques. Optimistic updates are for predictable actions, and they revert on failure. Content-shaped skeletons are what slow data shows.